Knowing what infrastructure the Model Context Protocol (MCP) project already has, who owns it, and which tasks are still done by hand is the purpose of one planned piece of documentation. Ownership matters because changes to an existing setup should be agreed with its owners. Producing this record of existing infrastructure, owners and remaining manual tasks is an initial deliverable of the MCP Infrastructure Working Group.